Four `event.type` values drive a basic async tools loop in Claude Managed Agents (beta). `agent.custom_tool_use` starts the tool, `agent.message` prints text blocks, `session.status_idle` triggers a stop reason check, and `session.status_terminated` ends the loop. In this Python code, `stream` is the open session stream and `deploy` is the client's function that runs the tool and sends its result. It skips permission checks, so it suits only `always_allow` tools.

```python
for event in stream:
    match event.type:
        case "agent.custom_tool_use" if event.name == "deploy":
            threading.Thread(target=deploy, args=(event.id, event.input)).start()
        case "agent.message":
            for block in event.content:
                if block.type == "text":
                    print(block.text)
        case "session.status_idle":
            if event.stop_reason.type != "requires_action":
                break
        case "session.status_terminated":
            break
```